**`timeout_ms` on the `Monitor` tool**

`timeout_ms` sets the deadline, in milliseconds, of a watch started by the built-in `Monitor` tool in the TypeScript Agent SDK; a watch is the background source whose events are delivered to Claude. The default is 300000, and values up to 3600000 are accepted. The effective deadline never exceeds 1800000, which is 30 minutes, so a larger accepted value is shortened to that. When the deadline arrives, the watch ends and Claude receives one notice, letting it start a new watch if it still needs one.